**Decision guide: what to use in Claude for work you keep redoing**

Repeated work in Claude can be matched to a feature by asking what exactly repeats. An artifact, a term used below, is an output that Claude builds in a dedicated window beside the conversation, such as a document, deck, design, or dashboard.

**You assemble the same kind of deliverable by hand.** A status doc, a team deck, or a one-pager does not have to begin as a blank file. It can start as an artifact instead. Claude Docs creates living documents, Claude Slides creates presentations, and Claude Design creates visual work, including one-pagers. These three require a paid plan, and on Team and Enterprise plans an admin must have turned them on. Ask for the deliverable itself: "turn our Q3 results into a one-page doc for the leadership team" produces an artifact, while "summarize our Q3 results" produces a chat reply.

**You perform the same task again and again.** Recurring work can benefit from an interactive artifact that Claude builds once and you reuse, such as a tracker you update each week or a dashboard where you input monthly expenses and see a breakdown. Claude builds these in the conversation on every plan, including Free. On paid plans the result is saved in the Artifacts tab. On the Free plan it stays with the conversation that created it.

**You want Claude to know a specialized workflow.** Skills are the feature for this. A Skill is a reusable instruction set that teaches Claude a specialized workflow, so the reusable part is the instructions rather than an output.

| What repeats | Feature |
|---|---|
| A hand-built doc, deck, or one-pager | Claude Docs, Claude Slides, or Claude Design |
| A recurring interactive task | Interactive artifact |
| A specialized workflow | Skills |